A developer at an asset management firm is asked to build an AI agent that reports on how a group of listed companies is trading today and how their fundamentals have changed over several years. She expects to spend her first weeks writing and maintaining code against each data vendor's API.

Anthropic's Financial Analysis Solution (FAS) is offered as a production-ready foundation for building AI agents geared towards financial services. Its market intelligence integrations are direct connections to FactSet, S&P Capital IQ and other data sets. Through them, agents can access real-time market data, corporate fundamentals and historical analytics without custom API development. Because the connections are pre-built, her agent can reach today's market data and the longer history through FAS, and she does not have to write those vendor connections herself.